An event-staffing company runs a Claude API agent that builds weekend shift rosters. It lingers over Saturday morning, then has little room left for Sunday. The developer's patch is a counter in application code that cuts the run off, so the roster simply stops halfway.

What the developer wants is for the model itself to know the limit and spread its work accordingly. Task budgets do this: the model sees the budget and paces its work to it. The feature requires a beta header and works only on supported models, so both need confirming before the counter is removed.

Two other details shape the design: what a task budget counts, and what happens when it runs out. Both are defined, along with the model list and the header, at `https://platform.claude.com/docs/en/build-with-claude/task-budgets.md`.